An IT engineer at an architecture firm wrote a script that reads and raises employees' Claude Enterprise spending caps. He now wants the same script to pull each person's spend for the month, and wonders whether he must juggle a second credential.

One Enterprise Admin API key can serve the whole workflow, provided it holds the scopes (permissions) of every API the script calls:

- `read:analytics` for the cost endpoint of the Usage and Cost Analytics API.
- `read:spend_limits` for `GET` endpoints of the Spend Limits API.
- `write:spend_limits` for `POST` and `DELETE` endpoints of the Spend Limits API.

The organization's primary owner creates the key in claude.ai and selects the scopes at creation, so the engineer should ask for all three. In a cURL request, the key goes in the `x-api-key` header alongside `anthropic-version`. The Spend Limits API serves Claude Enterprise organizations only.